**`reason: null` versus `content_scan: null` on a plugin version**

*Are these two nulls in the Claude Plugins API related? I keep mixing them up.*

They can be two stages of one situation. An `errored` content scan whose `reason` is `null` was prevented by a compliance configuration, such as zero data retention or customer-managed encryption keys. No new scan can run for as long as that configuration is in place, so trying for a rescan gets you nowhere.

The way forward is to store a new version of the plugin. That version is not scanned, and its whole `content_scan` field reads `null`, which is the second null you've seen. Once the configuration is gone, get a new scan.